**`InvokeModel`, `Converse`, Messages API: which Bedrock endpoint serves which for Claude?**

*Terse version: is Converse on bedrock-mantle?*

No. Amazon Bedrock has two endpoints that matter here, and they carry different APIs:

| Endpoint | APIs | Offering name |
| --- | --- | --- |
| `bedrock-runtime` | `InvokeModel`, `Converse` | Claude on Amazon Bedrock |
| `bedrock-mantle` | Messages API | Claude in Amazon Bedrock |

If your code calls `InvokeModel` or `Converse`, it belongs with `bedrock-runtime`. If you want the Messages API, in the same shape as the Claude API, use `bedrock-mantle` and the path `/anthropic/v1/messages`. The two offering names differ only in "on" versus "in," so the endpoint name is the easier way to tell them apart.